A video studio's pipeline developer, Hana, has Claude Code test an upload tool in the sandbox. The AWS keys are masked, meaning sandboxed commands hold placeholders that the sandbox proxy normally re-signs with the real credential. Her tool sends aws-chunked streaming uploads, and these die at the proxy before AWS ever sees them. She wants the tool to handle a response from AWS instead.

Streaming uploads are a form the proxy can't re-sign, and by default it denies them. Setting `streaming` to `"passthrough"` under `sandbox.credentials.sigv4` makes the proxy forward them:

```json
{
  "sandbox": {
    "credentials": {
      "sigv4": {
        "streaming": "passthrough"
      }
    }
  }
}
```

The key belongs in user settings (`~/.claude/settings.json`) or managed settings. The upload does not succeed: it travels signed with the placeholder key, and the tool receives AWS's own rejection.